Yuki's pull request has been open for three weeks, and she just rebased it cleanly. Claude's check reports **Code review skipped — no new changes**, but she would like one more look before merging. Her idea is to change a comment in the code just to make the diff different.

That workaround isn't needed. When Code Review, Claude's managed review service for GitHub pull requests, has kept an earlier review's result after a push, there are two direct ways to get a new review anyway. Yuki can post a top-level pull request comment:

```text
@claude review
```

Alternatively, she can click **Re-run** on the **Claude Code Review** check run. Either route also applies when the check run's title is **Code review not repeated — earlier findings still open**, the other title that signals a kept result.